Rosa runs a small bakery supply shop and wants Claude to look at what a few public websites say today, without her signing up for yet another service first. In the Claude marketplace, at claude.com/marketplace/plugins/parallel, there is a plugin called Parallel that covers this need. Its listing describes it as offering web search, web research and web scraping for public pages. Web scraping here means pulling data out of a web page. The listing also says that a user can search the web and read pages without an account, so Rosa does not have to register before she tries it. To get it, she opens the Parallel page in the marketplace and uses the "Add to Claude" link. The scope named in the listing is public pages.